**Symptom finder: four surprises after upgrading to TypeScript SDK 0.122.0 with Agent Skills**

TypeScript SDK 0.122.0 is the first TypeScript release in which `client.beta.skills` stops sending the `skills-2025-10-02` beta header and returns the same shapes as `client.skills`. The equivalent releases are Python 1.2.0, Go 1.68.0, Java 2.59.0, PHP 0.45.0, Ruby 1.67.0, and C# 12.44.0.

**A container entry typed as `BetaSkill` no longer fits.** In the beta Messages types, the reference to a Skill inside `container` is now `BetaContainerSkill`. Change the annotation and leave the data alone, since `type`, `skill_id`, and `version` are as before. The name `BetaSkill` was reassigned to the Skill resource, mirroring the non-beta pair `Skill` and `ContainerSkill`.

**The old response types don't match.** The beta namespace now returns `BetaSkill`, `BetaSkillVersion`, `BetaDeletedSkill`, and `BetaDeletedSkillVersion`. (A PHP port would see `SkillVersion` and `DeletedSkillVersion` for the version types.) If the code can't be updated yet and depends on the beta-shaped types, stay on a release before 0.122.0 until it migrates.

**Deleting a Skill succeeded although it had versions.** With the header gone, one delete call removes the Skill and all its versions. This holds for `client.skills` and `client.beta.skills` alike, so staying in the beta namespace offers no protection.

**A known Skill is missing from the list, and fetching it gives a 400.** Check whether all of its versions were deleted while the integration used the beta. Such a Skill has no current version for `GET /v1/skills/{skill_id}` to return, and list responses omit it until a version is uploaded. Deleting it is still allowed.